**`mods are limited to your organization's by policy (allowManagedModsOnly)`**

This message comes from the built-in guard in Claude Code, the check that can refuse a mod (a plugin's hooks module). It means your organization allows only its own mods, so yours was refused. Claude Code writes it to the debug log, which you get by starting with `claude --debug`. It also shows in the transcript of a session that hot-reloads a plugin directory: an interactive session started with `--plugin-dir`, or one with hot reloading on for mods Claude wrote.